The admin panel of a ski-rental assistant has a model dropdown offering `claude-opus-4-6`, `claude-sonnet-5` and `claude-opus-5-6`. Its developer plans a "beta" badge for the "alert me when the agent is waiting" toggle, and has started a lookup table on the theory that older models have a stable version of it.

The table is unnecessary. That toggle is backed by Claude Managed Agents webhooks, which notify an endpoint of major state changes such as `session.status_idled`. Webhooks are in beta on every model, so the status never varies with the dropdown.

Put the badge on the toggle itself and show it for all three models. Whichever model the shop picks, the required beta header is `managed-agents-2026-04-01`, and the status is beta on both the Claude API and Claude Platform on AWS.